**Reference card: omit, clear or replace, field by field**

In Claude Managed Agents, a session created with an `agent` object of type `agent_with_overrides` can change five configuration fields for that session alone. Two of the three possible states behave the same way for every field. An omitted field is inherited from the referenced agent version, and a supplied value replaces the agent's value in full. The third state, clearing with `null` (or `[]` for list fields), depends on the field.

| Field | Result of clearing it |
|---|---|
| `system` | The session runs with no system prompt. |
| `skills` | The session runs with no skills. |
| `model` | Never allowed. `model: null` returns 400 `agent_model_required`. |
| `tools` | Returns 400 when the session's effective `skills` is non-empty, since skills require the `read` tool. |
| `mcp_servers` | Returns 400 when the effective `tools` still has an `mcp_toolset` referencing one of the agent's servers. |

"Effective" refers to the value that the session ends up with, whether inherited or overridden. An inherited field can therefore block a clear even though the request never mentions it. To remove MCP servers, override `tools` in the same request with a list that drops the `mcp_toolset` entries, and clear `mcp_servers` alongside it.

Full replacement has a side effect on `model` that resembles clearing. The `model` object may hold an `inference_geo` pin, and an override that leaves this field out removes the agent's pin for the session, which then follows the workspace's default inference geo. When the override does include `inference_geo`, that value is applied. The overridden value is validated against the workspace's `allowed_inference_geos` at session create.